To save a uniquely named copy of a file before Claude edits it with the Claude API's text editor tool, Python code can prefix the base name with a UUID and copy the file into a backup directory that Claude cannot edit. A nonexistent file has nothing to copy, so an `os.path.exists` check guards the `shutil.copy` call and the fallback result is `None`. The helper `backup_file` does this:

```python
def backup_file(file_path, backup_dir):
    backup_name = f"{uuid.uuid4()}-{os.path.basename(file_path)}"
    if os.path.exists(file_path):
        return shutil.copy(file_path, os.path.join(backup_dir, backup_name))
    return None
```